**Q: I assumed `sessions_completed_total` only counted sessions whose process exited 0. Ours also goes up on timeouts. Is that a bug in the Claude Code self-hosted runner?**

It's expected. The runner in a Claude Code self-hosted environment (public beta on Team and Enterprise plans) counts a session as completed whenever it ends cleanly, and exit code `0` is only one way to do that. The counter increments when:

- the session's child process exits on its own with code `0`
- the session is archived or deleted while the child is still connected
- the runner hands the slot back cleanly

A clean handback means one of these: releasing the session at the idle timeout, the retire time or the `--kill-session-after-min` limit; a startup timeout; or a server-side deassign that the runner's poll loop noticed before the child exited.